Before wiring up live calls, the developer of a bicycle repair chatbot wants a fake stream for UI tests, one that mimics an answer arriving piece by piece with a source reference attached. What should the fixture emit, and in what order?

A streamed Claude API response with citations enabled (citations link claims to passages in supplied documents) can run like this:

1. `message_start`
2. `content_block_start`
3. `content_block_delta` whose `delta.type` is `text_delta`
4. `content_block_delta` whose `delta.type` is `citations_delta`
5. `content_block_stop`
6. `message_stop`

Steps 3 and 4 have the same event name. Citations have no top-level event type of their own; they travel as `content_block_delta` events just as text does. The fixture should reproduce that, and the chatbot's handler should branch on `delta.type`: `text_delta` carries `text` to display, and `citations_delta` carries a `citation` to attach to the current text block.